**Letting Claude read HubSpot sales data without exports**

Exporting files and pasting numbers manually is unnecessary when the sales data lives in HubSpot and the work happens in Claude.ai. Claude can fetch metrics whenever they are requested, for instance October through December revenue for a Q4 report, provided the account has been connected. The feature that enables this is the HubSpot connector, and the place to enable it is Settings > Capabilities.